**I want to skip straight to tuning settings for speed on my Claude agent. Why would I build an eval first?**

Making a fast agent is relatively easy. Making a fast agent that maintains your desired behavior is harder. That is why Anthropic's "Latency Optimization on the Claude API" cookbook begins with an eval before it touches any lever.

The eval does two jobs: it measures latency, and it establishes a quality bar to hillclimb against, meaning you improve step by step while checking each change against that bar. With it in place, you can try levers such as prompt caching, effort, or a different model and look for the fastest configuration that still meets your accuracy bar.